Turn five of a chat should carry the same refusal-retry settings as turn one. A developer who enables the retry on the first Claude Messages API request and then omits it from the rest has missed a rule of server-side fallback, the beta feature that reruns refused requests on another model. The rule is to keep two things on later requests: the beta, such as `server-side-fallback-2026-07-01`, and the `fallbacks` field.